**The Notes tag of the Zoom Contact Center API**

Notes is a group of four operations: three GET requests and one PATCH. They list notes, list the notes of one engagement, get a single note and update a single note. The endpoint inventory in the Zoom plugin, from Anthropic's knowledge-work-plugins repository, has no create or delete operation under this tag.

```
GET   /contact_center/engagements/notes                           notes
GET   /contact_center/engagements/{engagementId}/notes            engagementNotes
GET   /contact_center/engagements/{engagementId}/notes/{noteId}   getNote
PATCH /contact_center/engagements/{engagementId}/notes/{noteId}   noteUpdate
```